A legal engineer keeps hearing from colleagues about useful Claude workflows that other lawyers have written and shared publicly. He would like to try some, but he wants each one vetted before it is installed and wants a way to keep them current.

The Legal Builder Hub plugin for Claude does this job. It finds, reviews, installs, and updates community-built legal skills from registries like Lawvable; skills are reusable, encoded workflows that teach Claude to complete specific legal tasks in a repeatable way. Every install goes through three checks: a security review, a license gate, and a freshness check. Anthropic calls the plugin "the trust layer for the open legal skills ecosystem." Unlike plugins such as Litigation Legal or IP Legal, which do practice-area work, this one manages the skills that other people have built.